**Deleting an Admin API key from Ruby: added, then removed**

Ruby code that deletes an Admin API key depended on an endpoint that the Anthropic Ruby SDK dropped in 2.24.0 (2026-12-21), one week after deletion had been added. Deletion first appeared in 2.21.0 (2026-12-14), together with reading, updating and listing Admin API keys. Narrowing the API key list by principal or type also dates from 2.21.0, as does the `key_type` field.